**What is the RUNBOOK.md file in the Zoom plugin's video-sdk skill, and does the skill need it to work?**

That file, `skills/video-sdk/RUNBOOK.md`, is the Video SDK 5-Minute Preflight Runbook. It ships in the partner-built Zoom plugin inside Anthropic's `knowledge-work-plugins` GitHub repository, and it is meant to be run before deep debugging so that the most common Zoom Video SDK failures get caught fast. It is not a required skill file. The runbook calls itself an operational convention, recommended but optional, and points out that the agent-skill standard entrypoint is `SKILL.md`. It adds that `SKILL.md` also serves as a navigation convention for larger skill docs.